**Worked example: laying out a student handout and an observation template**

Suppose a lesson's `lesson.json` holds student materials that fill two sheets and an observation template. The rules in `rendering/claude-artifact.md`, from the `k12-lesson-plan-creation` skill in Anthropic's anthropics/k12-teacher-skills repository, would have Claude handle them as follows.

Both documents become Design pages. Students write on their materials, and the teacher writes on the observation template during class. Each document receives its own page on the Design canvas, named "Student materials" and "Observation template". All of a document's artboards stay on its page, which means that exporting that page gives exactly that document. Claude records the ordered artboard list, the canvas pages and the opening page in the canvas settings before writing any artboard, then writes one batch per document.

Every sheet of paper is a fixed US-Letter artboard of 816 × 1056. The handout's two artboards are named `student_materials-p1` and `student_materials-p2`, sit left to right in reading order, and carry the plain name as their title. Neither student pages nor the observation template may be tall or flowing.

Claude plans each page's height before writing it, because anything rendered past the limits is cut off. The first sheet is filled before the second begins, and the break comes when the next task or section won't fit or where `lesson.json` starts a new page. If the last item on a sheet is a writing space or grid, it extends to the bottom margin, and the extra height goes to the area someone writes in, never to a header.

All of the handout's content from `lesson.json` appears on these pages, with shared wording unchanged. Its blocks name things without fixing their look, so an answer box is designed as room to write in whatever form suits the page.